Source code cannot answer every question a threat model raises, so the April 2026 Claude Cookbook vulnerability detection agent works in two passes. First, `claude-opus-4-7` uses the `Read` tool on the code and produces a draft covering context, assets, entry points and trust boundaries, and threats, plus a list of open questions. Next, the application owner supplies answers, after which the model adjusts likelihood and impact and saves `THREAT_MODEL.md` beside the target. Both passes are turns in a single `ClaudeSDKClient` session of the Python Claude Agent SDK, and they are called bootstrap and interview.